**`worktree.location` (Claude Desktop SSH sessions)**

`worktree.location` is a Claude Code setting that chooses the folder on a remote machine where Claude Desktop SSH sessions create their git worktrees. When it is unset, worktrees go inside the project at `<project-root>/.claude/worktrees/`. The key requires Claude Desktop v1.44121.0 or later, and only the desktop app reads it. The `--worktree` flag, the `EnterWorktree` tool, isolated subagents, and background sessions ignore it.

```json
{
  "worktree": {
    "location": "~/worktrees"
  }
}
```